**Q: I'm catching up on Claude Code releases. Did 2.1.172 do anything for plugins, telemetry or the Chrome integration?**

It touched all three. For plugins, Claude Code 2.1.172 added a search bar that appears when you browse a marketplace's plugins in `/plugin`. For telemetry, it added a `model` attribute to the OTEL metric named `claude_code.lines_of_code.count`, so that metric now carries the model. For Claude in Chrome, it changed how the browser tools load: they now arrive in a single batched call, where previously there was one call per tool. The changelog lists that last item as an improvement to Claude in Chrome tool loading.